The "Features of Claude" module in the Claude Academy course "Claude on Google Cloud" covers extended thinking, image support, citations and prompt caching. Prompt caching gets three lessons: "Prompt caching", "Rules of prompt caching" and "Prompt caching in action". The module ends with the "Quiz on features of Claude".